# Four mistaken assumptions about Claude Fable 5.2 agents

**"It delegates at a fixed rate."** Delegation depends on the harness, the task, and the effort level. Given short tasks and a minimal subagent tool, Claude Fable 5.2 seldom started a subagent in Anthropic's testing. Inside an agentic coding product whose prompts invite delegation, it handed work off readily. At higher effort levels such as `xhigh` and `max` in an agentic coding product, it used subagents to review its own work, something Claude Fable 5.1 did not do on those tasks.

**"Every migration needs a new subagent tool description."** Rewrite the description only after seeing Claude Fable 5.2 start more subagents than the tasks call for. The rewrite helps most when the harness already encourages delegation and subagents consume a large share of tokens. With a plain tool description and no other prompt asking for delegation, you can likely leave it alone.

**"The model will infer the obvious exceptions to a 'never' rule."** Claude Fable 5.2 reads "never" as absolute. An agent told "never delete files" stops deleting files altogether. To have it keep that responsibility with a check attached, write "ask for approval before deleting files", and retain your own confirmation step for risky or irreversible actions.

**"Enough prompting produces an update after every tool call."** Two techniques combine to raise interactive updates. One is a reminder that the harness appends as a mid-conversation system message, where the platform supports those, after several steps with nothing for the user to read. The other is system prompt text asking for an opening line, brief updates, and a closing recap. Even with both, several tool calls can pass between updates. Claude Fable 5.2 does well on long-running asynchronous tasks, and Anthropic recommends it for work in which nobody needs frequent updates.